A business analyst, Fatima, is preparing a monthly chart. For each saved version of an item she needs to know which conversation it came from and when that version was made, so that she can group by conversation and sort by time.

Two fields in the Claude Compliance API answer this. Both belong to `ArtifactRetrieveResponse`, the metadata object returned by `GET /v1/compliance/apps/artifacts/{artifact_version_id}`:

```
claude_chat_id: string
created_at: string
```

The string `claude_chat_id` identifies the chat that the artifact belongs to, which makes it Fatima's grouping key. The field `created_at` is the creation timestamp of the artifact version. It is a string in date-time format, so she parses it as a date and time before sorting. The timestamp describes the version that was requested.